A platform engineer at a logistics firm runs a Claude apps gateway in front of mixed infrastructure: one team works on Amazon Bedrock, another on Google Cloud's Agent Platform, and a third calls Anthropic directly. He wants each team confined to its own destination and assumes that such a restriction is possible only on AWS.

The `groups` key covers all three. An upstream is an inference destination listed in `gateway.yaml`, and every provider accepts `groups`, a list of identity provider groups whose developers are the only ones allowed to reach that upstream. He can add it to a `provider: bedrock`, `provider: vertex` or `provider: anthropic` entry in the same way.

The condition to check first is the version. `groups` requires Claude Code v2.1.314 or later on every gateway replica, so he upgrades all replicas, not just some, before adding the key.